**What can a Snowflake customer do with Cortex Analyst?**

Cortex Analyst is the Snowflake tool into which the company integrated Claude. Anthropic's case study on Snowflake says it enables customers to obtain real-time insights from both structured and unstructured data and to convert natural language queries to SQL on complex databases. It also supports enterprise-scale conversational analytics, and governance controls are built in. More broadly, Snowflake's customers can use the Cortex AI platform to interact with their data, and the study says Claude enhances the performance of those interactions.